Account recovery needs attention when some of an app's users have no password with it. That is the position of anyone who registered for the app with a Claude account. The developer should provide these people with a means of getting their account back. The passwordless accounts come from Sign in with Claude, a feature currently in beta.